Running the Python examples of Claude's memory tool and context editing requires an API key and installed dependencies. The key comes from https://console.anthropic.com/ and is stored as `ANTHROPIC_API_KEY` in a `.env` file, which is created from a template:

```bash
cp .env.example .env
```

Dependencies go into a virtual environment made with `python -m venv .venv`. It is activated with `.venv\Scripts\activate` on Windows or `source .venv/bin/activate` on macOS and Linux, and then filled by `pip install -r requirements.txt`. These steps prepare the Claude Cookbook memory notebook for Claude Sonnet 4.6, dated May 22, 2025.